**`auto_raise`, `scope` and `source` inside `spend_summary`**

`auto_raise` is an object nested in `spend_summary` in the example response of the Claude API's `GET /v1/organizations/spend_limit_increase_requests`. It contains `expires_at`, `reverts_to` and `spend_limit_increase_request_id`. Its sibling objects `scope` and `source` are each shown with `type` `"user"` and a `user_id`.

```json
{
  "auto_raise": {
    "expires_at": "2019-12-27T18:11:19.117Z",
    "reverts_to": { "amount": "50000", "type": "amount" },
    "spend_limit_increase_request_id": "spend_limit_increase_request_id"
  },
  "scope": { "type": "user", "user_id": "user_01WxYzAbCdEfGhJkMnPqRsTu" },
  "source": { "type": "user", "user_id": "user_01WxYzAbCdEfGhJkMnPqRsTu" }
}
```